**Zoom Meeting SDK for Web won't work at all without SharedArrayBuffer, correct?**

No, it works. SharedArrayBuffer, the web API that enables shared memory in JavaScript, is not required for basic meeting functionality or for WebRTC, according to the Meeting SDK Web reference in the partner-built Zoom plugin in Anthropic's knowledge-work-plugins repository. What you get without it is a reduced feature set. Video is limited to standard definition, gallery view may show fewer participants, virtual backgrounds are unavailable, and some performance features are degraded.